**Principle-level criteria**

A principle-level criterion is a rubric line that states the general quality behind a specific request. In an eval for a Claude-powered app, the rubric is the list of criteria that outputs are graded against, and each line should be written at this level. For example:

- What the app's owner says: "it shouldn't cite Wikipedia"
- What the rubric says: "cites credible sources"

The rewritten version avoids hard-coding a single domain into the grader and captures what the owner actually cares about.